An architect of a construction-estimating product plans several cooperating agents in one session: one for materials, one for labor, one for the final bid. They draw on a large library of trade-specific procedures, and many procedures are shared. He needs to know how big the library can get and whether shared items count more than once.

In Claude Managed Agents (beta), these procedures are skills, reusable resources attached when an agent is created. Each session supports up to 500 skills. The limit applies to the session as a whole, and the count is the deduplicated set across every agent in it.

If all three agents attach the pre-built Excel skill `xlsx`, it counts once. Three agents with 200 entirely different skills each would total 600 and exceed the limit.